**Q: How much does showing summarized thinking really help, and does it slow the answer down?**

The Claude Cookbook's Latency Optimization guide (November 2, 2026) measured this on one insurance adjudication memo, streamed from the Claude API with adaptive thinking and repeated five times per setting. By the medians, the screen stayed empty for 64.5s without streaming, 26.3s when streaming with the thinking `display` field at `"omitted"`, and 4.2s with it at `"summarized"`. The summary put text on screen 22.1 seconds sooner.

Showing the thinking shouldn't change how long the model takes to answer. First answer text came at 26.3s versus 25.1s, and the reply finished at 64.5s versus 58.2s, differences that were within run-to-run variance. Latency changes with service conditions, so your numbers may differ.